Filesystem isolation is the requirement for running self-hosted Claude Managed Agents sessions (beta) side by side when they share a memory store. Both sessions need the store at the same path, so a single filesystem cannot hold both mounts at once. Give each session a filesystem of its own and the clash disappears. Using a sandbox for each session achieves this automatically, and extra machines aren't required, since many such sandboxes can run on one host.